Reasoning about code, judging which exposures become real-world risk, and sustaining long agentic workflows make up the one underlying Claude Opus capability that Anthropic said all the partner cybersecurity offerings in its May 21, 2026 article run on. That article also named three more companies that were then building defensive cyber offerings on Opus, with details to follow as each became available: BCG, Infosys, and SentinelOne.